Bumping the Anthropic SDK in a craft brewery's label-copy generator took Aiko five minutes, and she was ready to ship it that afternoon and patch whatever broke later. Moving a Claude API integration from API version `2023-06-01` to `2026-10-21` needs more than the bump.

There are two lists of code work. The first covers the API's breaking changes that touch this integration. For example, a Messages API request on `2026-10-21` that sends `temperature`, `top_p` or `top_k` returns a 400 error, even at the default value. The second covers the edits that the new SDK or CLI version requires on its own account.

Aiko should finish both lists, test the generator against `2026-10-21`, and only then release. The version upgrade and the fixes belong in one release, so shipping the bump first is the wrong order.